**Network Security in plugin-dev's mcp-integration skill**

"Network Security" is a list in the server types reference of the plugin-dev toolkit's mcp-integration skill, covering Model Context Protocol (MCP) servers used by Claude Code plugins. Its first rule is "Always use HTTPS/WSS", where WSS is secure WebSocket. The remaining rules are to validate SSL certificates, never skip certificate verification, and keep tokens in secure storage. A WebSocket server configured with a secure URL looks like this:

```json
{
  "realtime": {
    "type": "ws",
    "url": "wss://mcp.example.com/ws"
  }
}
```